**Headers for reading Google-managed project data controls**

A Claude API request that fetches a Google Cloud project's key and bucket settings for Claude on Google Cloud's Agent Platform involves two headers, and only one of them is required. You may leave out `anthropic-version`. You may not leave out `anthropic-beta`, since `GET /v1/organizations/providers/google/projects/{project_number}/data_controls` is a beta endpoint. The value that header has to include is `google-managed-data-controls-2026-09-01`.